**Approving an internal channel or narrowing the official ones**

An admin may want Claude Code users to run a channel from the company's internal marketplace, or to permit only some of the official channel plugins. By default, registration as a channel (a research preview MCP server that pushes events into a session) is open to every plugin on the Anthropic-maintained allowlist. Admins of Team, Enterprise, and Console organizations can swap in a list of their own that serves either goal or both together. They do it in managed settings, with `channelsEnabled: true` in place, by setting `allowedChannelPlugins`.